**Web search works but one web tool is missing in a HIPAA organization**

A developer using Claude Code in the terminal can keep using web search after their Claude Enterprise organization applies the HIPAA configuration (unified or earlier), yet another tool becomes unavailable. Moving the work to a cloud session, which an Owner can enable only under the unified configuration, doesn't restore it, since the tool is disabled there as well. The tool that is off in both places is WebFetch.